# Code review: a setup script for a folder connected to a Cowork session

The script below was written to fill `~/work`, a folder connected to a Cowork session in Claude Desktop. The folder `/data/assets` holds hard-linked files, meaning that one file has several names.

```bash
git clone --local /data/site ~/work/site
ln ~/work/logo.png ~/work/site/logo.png
cp -a /data/assets ~/work/assets
cat ~/.ssh/config > ~/work/hosts.txt
```

**Lines 1 and 2.** Hard links can't be made in a connected folder, so `git clone --local` and `ln` without `-s` both fail, as `cp -l` would. Clone without `--local`, and copy the logo.

**Line 3.** On a folder that holds hard-linked files, `cp -a` reports an error, and the copy ends up with only one name of each hard-linked file. Substituting `rsync -H`, using `mv` from outside the folder, or extracting an archive that holds hard links gives the same result. Use `cp -r`, or `rsync` without `-H`.

**Line 4.** `~/.ssh` is one of the protected folders that Cowork can't read or change. Connecting a parent folder doesn't help, since the protection holds even inside a connected folder, and a protected folder can't be added to a session directly. Some folders that other apps start programs from are protected in the same way. Remove the line.

Revised script:

```bash
git clone /data/site ~/work/site
cp ~/work/logo.png ~/work/site/logo.png
cp -r /data/assets ~/work/assets
```